**Having new hires governed by custom roles automatically in Claude Enterprise**

For newly provisioned members to fall under custom roles with no manual step, Claude Enterprise needs two things from the identity provider (IdP). Each member must receive the "Custom" role at provisioning, which is arranged by mapping their IdP group to "Custom" in the role mappings table under Organization settings > Organization and access. The IdP groups must also exist in Claude, where custom roles can be assigned to them. The first mechanism is IdP group-to-role mapping and the second is group sync, and both run over SCIM directory sync.